**Host allowlist: set on the agent or somewhere else?**

*I've been searching `AgentCreateParams` in the Rust SDK for a place to name the hosts my Managed Agents agent needs to reach. Nothing fits.*

That setting belongs to the environment's network configuration. Build limited networking with `BetaLimitedNetworkParams::new()`, name the hosts the agent needs in its `.allowed_hosts([...])`, and pass the value to `BetaCloudConfigParams::new().networking(...)`. The cloud configuration then goes into the environment's create parameters:

```rust
let network = BetaLimitedNetworkParams::new(); // list the hosts the agent needs in .allowed_hosts([...])
let params = EnvironmentCreateParams::new("my-dev-env")
    .config(BetaCloudConfigParams::new().networking(network));
let environment_id = client.beta().environments().create(params).await?.id;
```

Import all three types from `anthropic::types::beta::environments`. The `create` call is a beta method, and it adds its beta header itself.